**A 7.3 score for an ordered meal plan prompt**

Directing Claude to work out calories first, macros second and meal timing after that, with further stages following, produced an evaluation score of 7.3 on an athlete meal plan task. For comparison, the baseline prompt with no guidelines got 3.92, and a prompt listing the qualities of the output (quality guidelines) got 7.86. The ordered method that earned 7.3 in this test from the Claude with Amazon Bedrock course on Claude Academy is the process steps approach.